Every week a Portuguese tutor named Lucas records his Zoom lessons. He wants a personal page listing his recorded sessions with the transcript of each, and it only needs to look, never to change anything.

For that job the fitting permission is `recording:read`, described as "View your recordings". It is one of Zoom's classic OAuth scopes, which are named permissions for apps, and it is documented in `classic-scopes.md` within the Zoom plugin of Anthropic's `knowledge-work-plugins` repository.

Seven APIs are associated with `recording:read`: Get a meeting transcript, Get meeting recordings, List all recordings, Get meeting recording settings, Get registration questions, List recording registrants, and Get a meeting's archived files. Lucas's page would rely on List all recordings for the overview, Get meeting recordings for a particular lesson, and Get a meeting transcript for the text. All seven are Get or List calls.